**Q: Claude can only read web pages, can't it? I need something that clicks through a site and fills out a form.**

It does more than read. In the unified Claude experience, where chat and Claude Cowork share one conversation, Claude can open sites, read pages, click, and fill in forms. It has two browsers to work with: the one built into Claude Desktop, or your own Chrome browser through Claude in Chrome.

If you go with the built-in browser, keep Claude Desktop open, since Claude reaches that browser only while the desktop app is open. The unified experience is available on Pro, Max, and Ultra plans, and on Team and Enterprise plans where **Chat and Cowork unified** is turned on.